**Handling a `503` while denying a connector**

After a `503` on a connector denial, a client should not assume that nothing changed: any members the call had denied before it stopped remain denied. The fix is to send the same call again, which completes it. This follows from how the Deny Connector Request endpoint (`POST /v1/organizations/connector_requests/{directory_connector_id}/deny`) works, in steps that each take effect independently. It is a Claude API endpoint in the beta Connectors API, limited to Claude Enterprise organizations. Claude Platform (Claude Console) organizations and organizations with HIPAA readiness enabled are not eligible.